Supervisors at a water-bottling plant want one screen showing how close each line is to its daily target, tiny trend lines next to the numbers, and a control for narrowing the time window. Ren, who writes the plant's Blazor tools, looks at the DevExpress Blazor Components plugin in the Claude marketplace and finds devexpress-blazor-gauges. Despite its name, the skill handles more than gauges: it generates and configures DevExpress Blazor visualization components such as DxBarGauge, DxRangeSelector, DxSankey, DxSparkline and DxMap. Its description says to use it when building dashboards with gauges and range selection, which is what the supervisors asked for. Ren plans DxBarGauge for targets, DxSparkline for the small trends and DxRangeSelector for the time window.